**Anthropic's Tool Use Course: An Overview**

Anthropic keeps a set of educational courses in its public GitHub repository, anthropics/courses. One of them, stored in the `tool_use` folder, is a tutorial on tool use with Claude. It runs to six lessons, and Anthropic calls it comprehensive. In Anthropic's words, a learner who works through it will pick up "everything you need to know to implement tool use successfully in your workflows with Claude."

The lessons appear in a fixed sequence. The course opens with "Tool use overview" and moves next to "Your first simple tool". The third lesson is titled "Forcing JSON with tool use", and the fourth is "The complete tool use workflow". "Tool choice" follows as the fifth lesson, and the tutorial ends with "Building a chatbot with multiple tools".

That sequence matters to how the material is meant to be studied. Anthropic recommends beginning at the start, with "Tool use overview", and gives a reason: every lesson builds on key concepts that earlier lessons teach. A reader who opens "Tool choice" first, for example, would arrive without the concepts introduced in the four lessons that come before it.

Within the repository as a whole, the tool use tutorial is the last of five courses in Anthropic's suggested order. It comes after Anthropic API fundamentals, the Prompt engineering interactive tutorial, Real world prompting and Prompt evaluations.